**Why didn't the installer catch our bad domain? I assumed Claude Enterprise MCP tunnel setup validated it.**

It doesn't validate it. The setup component of an MCP tunnel stores the tunnel domain and the tunnel ID the first time it runs, and it can't check the domain. A wrong stored value is fixed with a procedure whose stages run in order:

1. Edit the wrong domain or ID in your configuration, without deploying the edit.
2. Get credentials for the correct tunnel, if your situation requires them.
3. Deploy the correct value.

If the tunnel is a research preview tunnel in claude.ai (a **Beta** badge, a **Beta token**, or no **Connect tokens** section on its page), this procedure applies only on release 3.0.0 or later.